A travel-itinerary planner uses `claude-sonnet-4-6` on the Claude API, and its developer is deciding how early in the 2027 roadmap a model upgrade belongs.

The model is Active, Anthropic's term for fully supported and recommended, but it has the earliest tentative retirement date of the four active Claude Sonnet models:

- `claude-sonnet-4-6`: not sooner than February 17, 2027
- `claude-sonnet-5`: not sooner than June 30, 2027
- `claude-sonnet-5-5`: not sooner than September 28, 2027
- `claude-sonnet-5-6`: not sooner than December 21, 2027

Each date is a tentative lower bound and not a fixed shutdown day. Moving the planner to `claude-sonnet-5-6` would give it the latest date among Sonnet models. These dates cover Anthropic-operated platforms, including the Claude API and Microsoft Foundry. A deployment on Amazon Bedrock or Claude Models on Google Cloud (Google managed) follows that partner's schedule.